**Claude API: "block_binding: Extra inputs are not permitted"**

*New here. An earlier error told me to set `thinking.block_binding.prefix_mismatch_behavior`, so I did, and now I get a different 400. Did I misspell something?*

Check your headers first. The Claude API accepts `thinking.block_binding` only with the `thinking-binding-controls-2026-08-01` beta header. When the field arrives without that header, the response is a 400 `invalid_request_error` with a message ending in:

```text
block_binding: Extra inputs are not permitted
```

There are three fixes for this message: add the header, turn thinking on, or remove the field. If you call Claude Sonnet 5.5 or Claude Haiku 5.5, note that `block_binding` works only with `thinking: {"type": "adaptive"}` on those two models.